Technical writer Sofia built a skill on claude.ai that includes a `!` command and an `@` file reference. Once it synced to Claude Code on her laptop, the command never ran and the file was never pulled in. The skill also shares a name with one of her local commands, and the local one wins.

All of this is intended. Claude Code 2.1.228 (August 11, 2026) hardened skills synced from claude.ai in three ways. They stopped shadowing local commands or MCP prompts. Their descriptions were sanitized and labeled. On your machine, their bodies no longer ran `!` commands or expanded `@` files.

Sofia should write synced skills so they don't depend on `!` commands or `@` expansion locally, and give the skill a name that differs from her local command.